Anthropic's Model Safety Bug Bounty Program is scoped to jailbreaks with two properties. They must be universal, meaning that they can reveal harmful information across a wide range of queries. They must also be detailed, meaning that they reveal highly specific harmful information related to biological threats. In practice, the jailbreak has to extract information that answers a set of harmful biological questions, which Anthropic shares with participants who have been accepted into the Program.